Warp built agents on Claude that study how a team corrects them and then rewrite their own skills so that they do better next time, according to the page for the claude.com webinar "How Warp builds self improving agents on Claude". That page contrasts this with the usual pattern, saying that most teams deploy an agent, watch it work, and move on.